Output shaped like "user ID: spend of limit" for each Claude Enterprise member has two cases to handle in Python. Some members have no limit, so a fallback label replaces the missing amount. The user ID should also be read only from rows whose scope type is `"user"`.

```python
client = anthropic.Anthropic()

for effective_limit in client.beta.organization.spend_limits.effective.list():
    scope = effective_limit.scope
    if scope.type == "user":
        amount = effective_limit.amount or "unlimited"
        print(f"{scope.user_id}: {effective_limit.period_to_date_spend} of {amount}")
```

The rows, which pair period-to-date spend with the monthly limit, come from the Spend Limits API through the Python SDK's beta `effective.list()` method.